An empty response changes where the next results go in an async tools loop on the Claude Messages API. Because that response isn't stored, the conversation still ends with your `user` message, and later results are merged into it. A "still running" result is swapped for the call's final outcome. That swap is correct only for a final result after a first `running` one, so don't reuse it unchanged if you send progress updates. Anthropic's Python loop detects the situation through `last_results`, a dict of the last message's results that is cleared only when a response is stored:

```python
if content:
    messages.append({"role": "assistant", "content": content})
    last_results.clear()
```